Unwrap, a Claude marketplace plugin for searching and analyzing customer feedback, lists six tools whose names refer to groups. Two are searches: `search_groups` and `search_actionable_groups`. One is `get_group_insights_playbook`. The remaining three refer to a group build: `prepare_group_build`, `confirm_group_build` and `get_group_build_status`. The Unwrap listing gives these names without describing each tool.